**Questions and answers: thinking and effort across Claude models**

**What is adaptive thinking?** It is the mode in which a Claude model chooses for itself how much to think, and the effort parameter steers that choice. Extended thinking is a different mode, found on earlier Claude models, where the developer sets `budget_tokens` manually.

**Which mode does Claude Opus 4.8 use?** Adaptive thinking. On the Claude API its effort defaults to `high`. Its reliable knowledge cutoff, the date through which its knowledge is most extensive and reliable, is January 2026, and its training data cutoff falls in the same month.

**Will the default carry over to Claude Opus 5.6?** No. Claude Opus 5.6 defaults to `medium` effort, and its adaptive thinking is always on. It matches Claude Opus 4.8's 1M-token context window and 128K max output, costs $4 / $20 per million tokens (input / output) instead of $5 / $25, and has an October 2026 reliable knowledge cutoff.

**Does any model in the current lineup default to `high`?** Claude Fable 5.2 does. Its adaptive thinking is always on, its price is $8 / $40 per million tokens, and its reliable knowledge cutoff is June 2026. It also offers 1M tokens of context and 128K tokens of output.

**How do the lower-priced models compare?** Claude Sonnet 5.6 ($2 / $10, October 2026 cutoff) has always-on adaptive thinking. Claude Haiku 5.5 (from $0.10 / $0.50, June 2026 cutoff) has adaptive thinking without the always-on designation. Each defaults to `medium` effort and has a 1M-token window with 128K max output.